# Code review: declaring the wait tool for Claude API async tools

The pull request adds async tools to a Claude API tool loop, on a model that supports them. A slow call gets a running result (a first `tool_result` with `"status": "running"`), and its output follows in a late result. The change adds this entry to `tools`, but only while a job is active:

```json
{ "type": "wait_20261101", "name": "wait", "max_wait_seconds": 600 }
```

**Comment 1: send the entry from the start.** Please add it on the first request of the conversation and keep it on every later request that sends `tools`. Inserting it midway changes `tools`, which affects prompt caching and preserved thinking. Removing it when the job ends is also wrong. Any request whose `messages` hold a running result or a late result must have the wait tool entry, and that stays true after all calls have ended.

**Comment 2: rename the existing helper.** The repository already defines a custom tool named `wait`. That tool doesn't count as the wait tool, and `tools` can't hold both. Give the custom one another name.

**Comment 3: nothing applies the 600 seconds.** The API passes `max_wait_seconds` on to Claude and does not enforce it. The loop needs its own timer.

**Comment 4: the handler assumes a job exists.** Once the entry is declared, Claude can call `wait` in any response, including when no call is running, and the application has to answer.

**Comment 5: check the forced tool paths.** The wait tool is one of the request's tools. Where forced tool use is allowed, a `tool_choice` of `any` can pick `wait`, and a `tool_choice` of `tool` can name it. The request that uses `any` must therefore be ready for a wait call.